CRED, an Indian fintech company, used Claude across its software development lifecycle, and Anthropic's customer story on the company reports four results. Execution speed for delivering features and fixes became 2x faster. Test coverage across existing codebases rose by 10%. Testing and observability coverage grew. Initiatives that had previously been lower priority were delivered end to end by team members working independently.